Designer-developer Joon uses Claude Code through Claude Desktop at work. In his user settings he re-opened a folder of reference images for sandboxed commands, and the rule has no effect. His administrator says she only restricted workspace folders in Desktop and never edited any sandbox setting.

Both accounts can be true. When an organization sets Claude Desktop's `allowedWorkspaceFolders` policy, Desktop turns on `sandbox.filesystem.allowManagedReadPathsOnly` in the settings that it passes to Claude Code.

With that key on, Claude Code honors only the `sandbox.filesystem.allowRead` entries from managed settings. These entries make paths readable again inside a blocked or hidden region, and Joon's comes from user settings, so it is ignored. Any `sandbox.filesystem.denyRead` entries he writes still count, since Claude Code keeps merging those from every settings scope the session loads.